Among the skills in Dx Devextreme, the DevExpress plugin in the Claude marketplace, devextreme-checkbox is the one for the DevExtreme CheckBox component, identified as dxCheckBox. It helps developers use that component in Angular, React, Vue, jQuery and ASP.NET Core Controls. CheckBox configuration and value states are two of the topics that call for this skill.